**Keeping test records out of payment reminders**

A list of overdue customers pulled from QuickBooks accounts receivable is not always made up of real customers, because some setups also hold internal billing accounts or test records there. Two checks address this ahead of drafting: customers who share the owner's email domain are filtered out, and customer names containing "Test," "Internal," or "Demo" are flagged. These are the instructions that invoice-chase, part of Anthropic's small-business plugin, gives to Claude.